Accepting the terms for Enterprise Frontier Safeguards (EFS), the Zero Data Retention beta from Anthropic, is a job for an Organization Admin, and it comes after Anthropic's confirmation of eligibility. An application precedes both steps if the offering isn't listed yet. Checking for the **Enterprise Frontier Safeguards** listing and accepting the terms happen in the same place in the Claude Console: the Programs page, at https://platform.claude.com/settings/programs.